**`client.beta`: the Ruby namespace for agents, environments and sessions**

`client.beta` is where the Anthropic Ruby SDK exposes Claude Managed Agents. Its resources are `client.beta.agents`, `client.beta.environments` and `client.beta.sessions`. Reaching them takes three setup steps: install the gem, require it, and construct a client.

```bash
gem install anthropic
```

```ruby
require "anthropic"

client = Anthropic::Client.new
```

With no arguments, the constructor resolves credentials from the environment.